A Python script that starts from a service account's ID can see that account's workspaces, or add one, through a single path: /v1/organizations/service_accounts/{service_account_id}/workspaces. A GET there yields `SyncPageCursor[ServiceAccountWorkspaceMember]`, and a POST yields a `ServiceAccountWorkspaceMember`. The Anthropic Python SDK exposes the two requests as `list` and `add` on `client.organization.service_accounts.workspaces`, and each takes `service_account_id` first, followed by keyword parameters.

```python
# client is the SDK client; params holds the request's keyword parameters
sa_workspaces = client.organization.service_accounts.workspaces
sa_workspaces.add(service_account_id, **params)   # POST
sa_workspaces.list(service_account_id)            # GET
```